**Timing an external API call made by a tool**

A tool executed by the Claude Python SDK tool runner often calls an outside service, such as a `get_weather` function querying a weather API. In an OpenTelemetry trace, the function's run is one span, `anthropic.custom_tool_use get_weather`, from the SDK's beta tracing. The HTTP request made inside the function can have a separate span, placed as a child of that tool span. The condition for getting it is that HTTP client instrumentation is installed.